**Choosing a Windows UI approach for Zoom video**

A developer integrating the Zoom Video SDK into a Windows desktop app can pick among three documented interface approaches. Writing native C++ on Win32 means calling the SDK with nothing in between. Choosing C# on .NET brings in a C++/CLI wrapper, whether the framework is WinForms or WPF, and WPF also needs conversion to BitmapSource. All three are laid out in the UI Integration Guide for Zoom Video SDK Windows, which belongs to the video-sdk skill of the partner-built Zoom plugin in anthropics/knowledge-work-plugins.